**How do I get a list of Claude chats out of the Compliance API, and what order do they come back in?**

Call the List chats endpoint of Anthropic's Compliance API:

```
GET /v1/compliance/apps/chats
```

It returns chat metadata, and it offers filtering so that a compliance review can be aimed at particular chats. The results are in chronological order, with time ascending, so earlier chats come before later ones. The sort uses the `order_by` key. When two chats tie on that key, their ids decide which one is listed first.